**Choosing SDK types by client path in C#**

A ferry operator's timetable assistant, written in C#, is about to gain one experimental Claude feature alongside its everyday question answering. The developer wonders whether the new call can reuse the request and response classes that the app already imports.

The official Anthropic C# SDK sorts its types into namespaces, and the method path being called decides which set applies. Calls under `client.Messages.*` work with the non-beta types in `Anthropic.Models.Messages`. Calls under `client.Beta.Messages.*` work with the beta-endpoint types in `Anthropic.Models.Beta.Messages`.

```csharp
// Timetable questions, sent through client.Messages.*
using Anthropic.Models.Messages;
```

```csharp
// Experimental feature, sent through client.Beta.Messages.*
using Anthropic.Models.Beta.Messages;
```

The existing timetable code therefore keeps its non-beta imports. The new feature takes its types from the beta namespace, because its request travels through the beta path.